# Worked example: giving local Code tab sessions a variable

Priya uses the Code tab in Claude Desktop with a Local environment, so Claude runs on her laptop and has direct access to her files. Her test scripts read `LOG_LEVEL` and `FEATURE_FLAGS`, and she wants them set only for one project.

She checks the layout first. Her new session shows the environment under the prompt box, so she can use saved local environments. Had it appeared above the box, she would be on the earlier layout, which has no saved local environments, and she would enter the variables in the local environment editor instead.

She opens the form for her project's saved local environment, selects **Environment variables**, and types one pair per line:

```
LOG_LEVEL=debug
FEATURE_FLAGS=beta-search
```

After selecting **Done**, if the dialog shows it, she selects **Save**; a brand-new environment would use **Create environment**. Then she starts a fresh session from that environment, because only sessions launched from it receive the values.

Adding `API_TIMEOUT_MS` to the same list would be less dependable. Desktop sets that variable itself, as it does `ANTHROPIC_BASE_URL`, and Desktop's value can replace hers.

Later Priya wants `LOG_LEVEL` in every local session, whichever environment it starts from. For that she adds it under the `env` key in `~/.claude/settings.json`. One condition applies: when the variable already exists in the environment Desktop launches the session with, Claude Code disregards the value from that settings file.